To find out which MCP server a static bearer credential authenticates against, a Terraform configuration can list a vault's credentials with the Anthropic Terraform provider (in public beta) and read the server's URL from each returned item. The value is a String flagged Sensitive, and it can be read but not set. In the `anthropic_beta_vault_credentials` data source it is the `mcp_server_url` attribute, the only attribute documented under the nested schema `items.auth.static_bearer`. Its full path is:

```
items.auth.static_bearer.mcp_server_url
```